Because code is deterministic and the interpretation of language is not, a check that really matters in a Claude skill may be better run by a program than described in prose. That is the argument Anthropic's guide to building skills makes for critical validations, and it cites the Office skills as places to see the approach. The technique it suggests considering is to bundle a script with the skill to carry out the checks programmatically.